Comparing implied with realized volatility requires realized figures that line up with implied tenors. In the LSEG Financial Analytics Plugin, close-to-close realized vol is measured over three windows of 20, 60 and 90 days, and each is set against the implied vol tenor that matches it. The prices come from a call to `tscc_historical_pricing_summaries` with `interval: "P1D"` and `tenor: "1Y"`. This calculation is step 5 of the `/analyze-option-vol` command.